Sessions that other API keys create in a shared Anthropic workspace still trigger your webhook, yet your key can't read them. A handler for Claude Managed Agents events should expect that case and catch the 404 or 403. It should not swallow a 429 or 5xx, since those are real failures that call for a retry. The Linear × Claude Managed Agents setup guide gives this rule for the `sessions.retrieve` call that the handler makes on receiving an event.